`next_page` is the pagination cursor in the response of `GET /v1/organizations/rate_limits`, the beta List Organization Rate Limits endpoint of the Claude API. It is an opaque string. If the `limit` query parameter cut the result short, send the cursor back as the `page` query parameter to fetch the entries that remain. A `null` value means nothing is left beyond the current response. In this request, `NEXT_PAGE` holds the cursor from the previous response:

```bash
curl "https://api.anthropic.com/v1/organizations/rate_limits?limit=5&page=$NEXT_PAGE" \
    -H 'anthropic-version: 2026-10-21' \
    -H "Authorization: Bearer $ANTHROPIC_API_KEY"
```